A vice president of engineering is deciding whether to mandate a new coding tool from the top or let developers discover it themselves. He looks for an example of how adoption spread at another company.

At Ramp, a financial operations platform, use of Claude Code began as individual experimentation and quickly grew into a grassroots movement, according to Anthropic's customer story. Austin Ray, Senior Software Engineer at Ramp, described the mechanism: "Engineers would try it on their own and have such a transformative experience that they felt compelled to share with their colleagues. That initial experience created enthusiasm that spread further across our organization." In Ray's account, the spread of Claude Code came from engineers trying it alone and then telling coworkers, and that enthusiasm carried it further across Ramp.